A car-rental company has one shared Azure key vault for many applications. A developer plans to let the self-hosted Claude Managed Agents server behind its fleet agents write there too, expecting that a distinct name prefix will keep the server away from the other applications' secrets.

On Azure, a prefix does not confine access, because an Azure role covers a whole key vault. The Managed Agents deployment needs a key vault of its own, and that vault must use Azure role-based access control. Access is then granted in three steps:

1. Replace `SUBSCRIPTION_ID` in `iam/azure-key-vault-role.json`, found in the release archive.
2. Create a custom role from that file.
3. Assign the role on the key vault to the identity that the server runs as.

The server's `secret_store` settings then name the dedicated vault in `vault_url`. Running `cma-server validate-store` against it comes before relying on it.